**The merchant agent prompt on chips and approval**

The prompt of the reference merchant agent in Anthropic's anthropics/commerce-agents repository states that no chip approves or applies a change. It says this when host approval is in force. Host approval is the `require_host_approval` setting, `True` by default, under which `apply_change` succeeds only for a change id held in `MerchantSessionState.approved_change_ids`, which only host code writes.